**Can I override one of the skills that ship with Claude Code, like `/doctor`, with my own?**

Yes, unless Claude Code reserves the name. The skills included with Claude Code are called bundled skills, and an enterprise, personal, or project skill with the same name replaces the bundled one. A project skill at this path replaces `/doctor`:

```text
.claude/skills/doctor/SKILL.md
```

The alias isn't replaced in this example: `/checkup` still runs the bundled skill. To confirm that your version loaded in a local terminal session, run `/skills` and look for it. That list omits bundled skills, so a `doctor` entry there isn't the bundled one.